"It was approved last quarter, so can we skip review this time?" For Agent Skills deployed across an enterprise, the answer is no. Two gates stand between a revised Skill and production. One is a full security review, the same as a brand-new Skill would get. The other is a run of the full evaluation suite, which has to happen before promotion. Both follow from one rule in the versioning strategy: treat every update as a new deployment.